**What does a spend limit look like in the Claude Enterprise Admin API?**

The SpendLimit object is a limit configured at one scope level, such as a user or a seat tier. The API is in public beta for Enterprise plans with usage credits enabled.

```json
{
  "type": "spend_limit",
  "id": "spl_01AbCdEfGhIjKlMnOpQrSt",
  "created_at": "2026-05-01T12:00:00Z",
  "updated_at": "2026-05-03T09:14:11Z",
  "scope": { "type": "user", "user_id": "user_01AbCdEfGh" },
  "amount": "50000",
  "currency": "USD",
  "period": "monthly"
}
```

`type` is always `"spend_limit"`, and `id` starts with `spl_`. The two RFC 3339 timestamps record when the limit was first set and last changed. `amount` is a string in minor units, so `"50000"` is 500.00 USD, while `null` means unlimited. `currency` is the organization's ISO 4217 billing currency, and `period` is the recurring window over which `amount` is enforced.